When a Zoom event receiver runs in more than one AWS Lambda environment, the secret token can end up mismatched between them. A separate problem arises when a team counts on User OAuth while the receiver flow does not support it. The Zoom plugin for Claude in anthropics/knowledge-work-plugins names these as the two risks, in its rivet-sdk skill, of deploying a Rivet client with `AwsLambdaReceiver`.